Early April was when accepted applicants could expect an email notification, according to Anthropic's page for its Tokyo developer event of 10 June 2026, which also said applications had closed. Because space is limited, attendees had to apply for a place. Cost was not a condition: the livestream and in-person attendance are both free at Code with Claude.